**Q: There's a line called "Applied balance" on my Claude Max invoice. Did I get a promo discount, or is this an extra fee?**

Neither. On an invoice for a web-purchased Claude Pro, Max, or Ultra plan, "Applied balance" means that a credit already sitting on your account paid for part or all of the invoice. It adds no new charge, and it isn't a discount on that invoice. One way to end up with such a credit is a mid-cycle plan change in which the old plan's remaining value exceeded the cost of one cycle of the new plan. That excess is stored on the account and used automatically towards later invoices.